**The admin key that will not register an identity provider**

Tomás, an IT administrator at a publishing house, has an Admin API key for his company's Anthropic organization. He plans to use it to add a trusted identity provider for automated jobs, and a colleague warns him that the key is the wrong credential.

The colleague is right. The Claude API's Create Federation Issuer endpoint, `POST /v1/organizations/federation_issuers`, does not accept Admin API keys. This endpoint registers an OIDC issuer for workload identity federation, and it requires an OAuth access token with the `org:admin` scope. Such a token comes from one of two places: a workload identity federation rule, or this login command:

```bash
ant auth login --scope org:admin
```

Tomás logs in with that scope and sends the resulting access token as the bearer token in the request's `Authorization` header.